Workspace limits on Claude Platform include spend limits and rate limits, and the Claude Console doesn't put them on the same page. A workspace's spend limit is set on one Console page, and its rate limits are set on a different one. Configuring both kinds for a workspace means visiting each page.